**Q: How can I tell which tools a Business Pulse report actually pulled from, and whether one of them failed?**

Check the Appendix at the end. The business-pulse output template in Anthropic's Small Business plugin records four things there. "Window" gives the date range. "Sources pulled" lists the connectors (links to outside tools) that returned data. "Sources unavailable" lists the missing ones with a reason, as in the template's examples "Gmail — auth error" and "Zoho Desk — not connected". "Thresholds used" notes any TODO thresholds that are still defaults.